# How to mock an MCP tool for a Claude Code plugin eval

These steps let `claude plugin eval` (Claude Code v2.1.269 or later) test a plugin whose skills call MCP tools while the real service stays out of the run.

1. **Find the server name.** Use the name the server has in your plugin's MCP configuration. This example uses `tracker`.

2. **Create one Markdown file per tool.** Save it as `evals/mocks/<server>/<tool>.md` to cover every case in the suite, or place it under a single case's `mocks/` directory to cover only that case. For a `create_issue` tool, the path is `evals/mocks/tracker/create_issue.md`.

3. **Write the reply.** The body is what Claude gets back from the tool. This mock validates the input and repeats the title:

```markdown
---
expect:
  title: string
  priority: [low, medium, high]
---

Created issue #4821: {{input.title}}
```

4. **Add substitutions where needed.** `{{input.<field>}}` pulls a field from the call's input. `{{file:fixtures/{input.<field>}.json}}` pulls in the contents of a fixture file stored beside the mock. To simulate a failure, put `error: true` in the frontmatter, and the body arrives as a tool error.

5. **Run the suite.** By default Claude Code registers substitute servers under your plugin's server names. A mocked tool answers from its file and needs no `--allow-tools` grant. A tool without a mock file is unavailable to Claude, so write a file for each tool the case relies on.

6. **Read the `mocked:` progress line.** An entry of the form `plugin_<plugin>_<server>[not started: no mock]` marks a substitute that has no mocks at all.

Substitutes replace the servers only. They place no sandbox around the plugin, which runs as you.